**People drop all sorts of files into our tool. What's the rule for office formats versus things like CSV when I want Claude to read them?**

Ask whether the file is already plain text. The Claude API `document` block, the content block that carries a source document for citations, doesn't support some file types, with .docx and .xlsx as examples. Convert those files to plain text first, then include the resulting text directly in the message content. Files that are plain text to begin with, such as .csv and .md, have an additional option: they can be uploaded, provided you give them an explicit `text/plain` content type. In practice, a Word memo or an Excel workbook needs a conversion step in your pipeline, while a CSV export or a Markdown file doesn't.